**How to tailor the Claude Code terminal interface (2.1.41 to 2.1.47)**

Claude Code, Anthropic's terminal coding tool, received several personalization options in versions 2.1.41, 2.1.45 and 2.1.47. These steps use them.

1. **Replace or extend the spinner tips.** Version 2.1.45 added the `spinnerTipsOverride` setting. Put your own tip strings in the `tips` array. Setting the optional `excludeDefault: true` shows only your tips instead of the built-in ones.

```json
{
  "spinnerTipsOverride": {
    "tips": ["Run the linter before committing", "Keep commits small"],
    "excludeDefault": true
  }
}
```

2. **Configure multi-line input.** Version 2.1.47 added a keybinding action called `chat:newline` for configurable multi-line input.

3. **Show added directories in a statusline script.** The `/add-dir` command adds directories to a session. Since 2.1.47, the `workspace` section of the statusline JSON includes `added_dirs`, which exposes those directories to external scripts.

4. **Name the session.** Run `/rename` with no arguments and, since 2.1.41, Claude Code auto-generates a session name from the conversation context. From 2.1.47 the command also updates the terminal tab title by default.

5. **Return to earlier work.** The resume picker lists 50 sessions initially as of 2.1.47, up from 10, for faster session discovery.

6. **Look for config backups in the new place.** Version 2.1.47 moved config backup files out of the home directory root and into `~/.claude/backups/` to reduce home directory clutter.